**Merging results when Claude hasn't replied**

A board-game publisher uses Claude to launch thousands of simulated playtests. The developer appends a new message whenever a simulation reports in, so the history sometimes shows "still running" and "finished" for the same job with nothing from Claude between them.

With async tools on the Claude Messages API (on models that support them), a slow call first gets a running result and later a final one. The last message decides where new results go. If Claude has responded since the previous results, they open a fresh `user` message. If it hasn't, they join the previous results message, and a call's newer result overwrites its older one.

```python
def add_results(results: list[ToolResultBlockParam]) -> None:
    if last_results:
        messages.pop()
    for result in results:
        last_results[result["tool_use_id"]] = result
    messages.append({"role": "user", "content": list(last_results.values())})
```

In this Python helper, `last_results` is a dictionary that is cleared whenever a response is stored.